**Question:** My scATAC-seq matrix still has values above 1. My understanding is that I should turn it into zeros and ones before training PeakVI. Have I got that right?

**Answer:** Yes. PeakVI, the scvi-tools model for single-cell ATAC-seq data, works with binary accessibility, meaning that a peak is either open or closed in a cell. The PeakVI reference in the scvi-tools skill of Anthropic's Bio-Research plugin therefore binarizes the matrix before training if it is not already binary. Any value greater than zero becomes 1, and the result is stored as `np.float32`. A second line prints the unique stored values as a check:

```python
import numpy as np

adata.X = (adata.X > 0).astype(np.float32)

# Verify
print(f"Unique values: {np.unique(adata.X.data)}")
```

In the reference, this step comes at the end of quality control and before peak selection.